**Questions and answers: Claude thinking across tool calls**

*Is this a beta capability?*
No. Thinking across tool calls, where Claude reasons between one tool call and the next, has stable status. That holds on the Claude API, Microsoft Foundry, Claude Platform on AWS, Amazon Bedrock including bedrock-runtime, and both the Anthropic managed and Google managed forms of Claude Models on Google Cloud.

*Is it ZDR eligible?*
Yes, although Covered Models are subject to restrictions.

*Which models are listed for Anthropic's example agent?*
The 5-series entries are `claude-fable-5`, `claude-fable-5-1`, `claude-fable-5-2`, `claude-mythos-5`, `claude-mythos-5-1`, `claude-mythos-5-2`, `claude-opus-5`, `claude-opus-5-5`, `claude-opus-5-6`, `claude-sonnet-5`, `claude-sonnet-5-5`, `claude-sonnet-5-6` and `claude-haiku-5-5`. The 4-series entries are `claude-opus-4-5-20251101`, `claude-opus-4-6`, `claude-opus-4-7`, `claude-opus-4-8`, `claude-sonnet-4-6` and `claude-haiku-4-5-20251001`. The list also includes `claude-mythos-preview`.

*How do I see the reasoning in my own logs?*
The Python example for `claude-opus-5-6` sends `thinking={"type": "adaptive", "display": "summarized"}`, in which the `display` setting supplies readable text in thinking blocks. It then walks the response content and picks a field according to block type:

```python
for block in response.content:
    match block.type:
        case "thinking" if block.thinking:
            print(f"[thinking] {block.thinking}")
        case "tool_use":
            print(f"[tool_use] {block.input['id']}")
        case "text":
            print(f"[text] {block.text}")
```

Thinking is printed only when it is non-empty. The `'id'` key is the argument of the example's `get_record` lookup tool.